**Avoiding translation between MCP discovery formats**

To spare tools from needlessly translating one format into another, the metadata for a remote Model Context Protocol (MCP) server's identity, documentation and remote endpoints is kept compatible, where practical, across two formats. The schemas are not merged, so their owners can change them independently. The formats in question are the MCP Registry's `server.json` and the MCP Server Card, the pre-connection discovery document introduced by SEP-2127 (Final, Extensions Track, created 2026-01-21).